Whoever registers a CMEK (customer-managed encryption keys) key in Claude for Claude Platform on AWS needs the key's ARN. When the key is made from a terminal, that ARN comes back in the command output as `KeyMetadata.Arn`. The key policy is read from a local file, `key-policy.json`, which has to be saved in advance, and `<REGION>` stands for the key's region. The AWS CLI command that does this is `aws kms create-key`:

```bash
aws kms create-key \
  --region <REGION> \
  --description "Anthropic CMEK" \
  --key-usage ENCRYPT_DECRYPT \
  --policy file://key-policy.json
```